Kwame maintains an MCP server that converts video files in the background. Whenever anything goes wrong, including a tool result that merely reports a problem, he marks the job as failed and moves on.

That habit breaks the rules of the MCP Tasks Extension. SEP-2663, created 2026-04-27 and Final (the current MCP specification is authoritative for any later changes), reserves the task status `failed` for one case: the request failed because of a JSON-RPC error during execution. The task then carries the JSON-RPC error details in its `error` field:

```ts
export interface FailedTask extends Task {
  status: "failed";
  error: JSONObject;
}
```

The `failed` status MUST NOT be used for errors that are not JSON-RPC errors. When Kwame's tool returns a result with `isError: true`, the task belongs in `completed`, with that output in `result`.